To cap spending on work that exceeds members' seat allowances, a Claude Team plan organization can set an organization-wide spend limit in Organization settings > Usage, and some organizations also have per-member limits available. When usage credits are turned on, work past a member's allowance is charged at standard rates, up to any such organization-wide limit. Anthropic's changelog gives these terms for Unified Claude, which combines chat with Claude Cowork.